A developer at a logistics company has created an empty Visual C++ project to bridge Zoom's native SDK to her team's C# dispatch app, and she needs the project settings that let it mix managed and native code. The Zoom plugin's guide "SDK Wrappers and GUI Integration," in Anthropic's knowledge-work-plugins repository, gives this configuration for the wrapper's `.vcxproj` file:

```xml
<PropertyGroup>
  <ConfigurationType>DynamicLibrary</ConfigurationType>
  <CLRSupport>true</CLRSupport>  <!-- Enable C++/CLI -->
  <CharacterSet>Unicode</CharacterSet>
</PropertyGroup>
```

`CLRSupport` set to `true` is the setting that enables C++/CLI, which the guide's wrapper uses to hold managed ref classes alongside native C++ classes that call the Zoom SDK. `ConfigurationType` is `DynamicLibrary`, matching the guide's description of the wrapper as a DLL that the C# app references. `CharacterSet` is `Unicode`. In the guide's quickstart layout, the file is `ZoomVideoSDK.Wrapper.vcxproj`.